"Building effective human-agent teams (beta)", a beta course on Claude Academy, addresses organizational readiness as well as concepts. Its outline contains "Getting your organization ready", "Organizational checklist" and "Some practical ways to get started". The last of these is the lesson that comes immediately before the course quiz.